**`ZoomVideoSDKInitParams`: domain and logging**

`ZoomVideoSDKInitParams` is the structure used to initialize the Zoom Video SDK for Windows. Its `domain` field, a `const zchar_t*`, is required and takes the value `L"https://zoom.us"`. The boolean `enableLog` enables logging, and `logFilePrefix` sets the log file prefix. The Windows API reference in the partner-built Zoom plugin, in Anthropic's knowledge-work-plugins repository, declares these as the first three fields:

```cpp
const zchar_t* domain;              // Required: L"https://zoom.us"
bool enableLog;                      // Enable logging
const zchar_t* logFilePrefix;        // Log file prefix
```